`draft-announcement` is a command in the partner-built Slack plugin kept in the GitHub repository anthropics/knowledge-work-plugins, at the path partner-built/slack/commands/draft-announcement.md. Its description reads "Draft a well-formatted Slack announcement and save it as a draft". The command works from whatever topic or context arrives in `$ARGUMENTS`, the placeholder for the input supplied with the command, turns that material into an announcement, and stores the result in Slack as a draft.